Writing an assumption into the proposal turns a later surprise into a change order instead of an argument with the customer. Suppose a rooftop job is priced on reaching the roof by the existing ladder, and the document says so, with an extra USD 1,800 applying if a crane proves necessary. That invented case is how the proposal-builder skill's output template, in Anthropic's Small Business plugin, illustrates the point.